**When a passing preserved-thinking test means nothing**

A test of thinking blocks on the Claude API can pass without checking anything. Perhaps Claude never produced thinking, or your code stripped all of it, or the chosen model isn't one with preserved thinking such as `claude-opus-5-5`. Leaving out the beta header `thinking-binding-controls-2026-08-01` is a fourth trap, if the model might accept failing blocks silently. With those ruled out, a pass still speaks only for the blocks examined in the sessions exercised. The definition of a clean run is narrow: no error came back, and no entry had the reason `prefix_binding_mismatch`.